When application code needs Claude's answer as JSON in a known shape, such as a contact record pulled out of an email, the developer describes that shape as a JSON schema and sends it along with the prompt. Claude's response conforms to the schema it received with that request. On Claude Platform, this capability is called structured outputs.